A tutoring app runs its agent on Claude Managed Agents, and the agent keeps notes about each student between sessions. One note wrongly says that a student has finished algebra. The developer has been starting throwaway sessions and asking the agent to fix its own file, which is slow and roundabout.

Those notes live in a memory store, a workspace-scoped collection of small text documents that persists across sessions (public beta). The host application can manage them directly through the API with the `client.beta.memory_stores.memories.*` methods in the Python SDK: `list`, `retrieve`, `create` and `update`, among others. They suit review workflows, correcting bad memories, and seeding a store out-of-band.

```python
mem = client.beta.memory_stores.memories.retrieve(memory_id, memory_store_id=store.id)
client.beta.memory_stores.memories.update(
    mem.id,
    memory_store_id=store.id,
    content="Algebra unit is still in progress.",
)
```

The SDK sets the `agent-memory-2026-07-22` beta header on these calls automatically.